**Briefing: What Anthropic measured about CLUE, and what it was still learning to measure**

CLUE (Claude Looks Up Evidence) is a detection and response platform built with Claude Code by Anthropic's Detection Platform Engineering team. It gives security analysts a natural language interface powered by Claude, connected to Anthropic's internal systems through tool use. Anthropic reported its impact in the article "How Anthropic's cybersecurity team built a threat detection platform with Claude Code".

**Volume of work.** Over 30 days of usage, CLUE automated roughly 12,000 queries and 27,000 tool calls. Anthropic's estimate for doing the same work by hand was 1,870 hours, or 234 person-days.

**Speed.** Anthropic translated those figures into 5-10x time savings compared to manual triage, and noted that the results were generated using Claude Sonnet and Opus models.

**Accuracy.** The team found this harder to quantify than speed. CLUE assigns each alert a disposition, which is a verdict of false positive, true positive, malicious or expected behavior. The team reviews these dispositions and tracks disagreements. When the article was written, it was still building the feedback loops needed to understand how often Claude catches something analysts would have missed, and how often analysts catch something Claude would have missed.

**Evidence available for review.** Transcripts help with the accuracy question. Every CLUE investigation can be audited for exactly what Claude examined and how it reached its conclusions.